**File checks (beta) in Inference hooks**

File checks extend Inference hooks to uploaded files and their Microsoft Purview sensitivity labels (MIP labels), and they are in beta. Inference hooks, offered only to Claude Enterprise organizations, send selected content to an AI security server that the organization chooses and hold it for an allow or deny verdict before Claude processes it. The default coverage is prompts and tool calls. Failed file checks count toward the same circuit breaker as failed prompt and tool call checks. Sustained server failures trip that breaker, and a trip stops checks of every kind.